Two `state` values are in play while a person signs up for your product from your connector with Claude (beta): the random one you send to `auth.claude.com`, and the one Claude sent you in its authorization request. An error report such as `error=server_error` or `error=access_denied` carries the second. Its destination is likewise the `redirect_uri` from Claude's request. Don't apply this rule to a callback with an unmatched `state` or a missing or wrong `iss`, which belongs on an error page on your site. A request saved over 30 minutes ago gets no redirect of any kind.